**Q: MCP transports group: how often does it meet, and where's the link to join?**

The Transports Working Group of the Model Context Protocol (MCP) has a regular meeting once a week. Its current time and the details for joining are listed at meet.modelcontextprotocol.io (https://meet.modelcontextprotocol.io). The group's charter gives no fixed day or hour, so check that page for the schedule that applies now. Meeting logistics and scheduling are decided autonomously by the group's Leads. To see what earlier meetings covered, look at the notes kept in the `meetings` directory of the `modelcontextprotocol/transports-wg` repository on GitHub.